Humans curate and own the documentation behind Anthropic's analytics agents, while Claude helps produce it: flagging undocumented models in CI, drafting column descriptions and proposing metric docs from query patterns. Anthropic's data team finds Claude exceptionally useful for this work. The work matters because poor or stale documentation is the failure the team sees in every reference surface its agents consult to navigate the warehouse. Those four surfaces are the sources of truth described in "How Anthropic enables self-service data analytics with Claude," dated June 3, 2026.